Three grading passes and 12m 56s were what one research brief needed to move from 5 of 7 coverage items, through 6 of 7, to 7 of 7 with all six citations verified and a `satisfied` result. The brief dealt with EV fast-charging economics. These figures describe a single run and will likely differ on a repeat. They come from the Claude Cookbook example published May 3, 2026 (default model `claude-sonnet-5-5`) for Outcomes, the Claude Managed Agents beta feature in which a grader agent checks a writer agent's work against a rubric.